Windows users who want to run iterative agent loops with the Ralph Loop plugin in Claude Code need Git for Windows. The requirement comes from the component that keeps the loop going. It blocks normal session exit and returns the unchanged prompt to Claude, and it is written in bash. That component is the plugin's Stop hook, and its file is `hooks/stop-hook.sh`.